**Project files and usage credits**

Project files in Claude count toward context whenever the documents stored in them are used in a conversation. For Pro, Max, and Ultra subscribers who have moved onto usage credits (pay-as-you-go billing that starts after a plan's included limits are fully used), the credits apply to all tokens processed. Project content is part of that total and isn't exempt from the charge.